**Questions and answers: KPMG's work with Anthropic**

These answers draw on Anthropic's interview with Todd Lohr, KPMG US Vice Chair and Head of Client Technology & Innovation, dated November 23, 2026.

**How large is KPMG, and what does it do?**
It is one of the world's largest professional services firms. More than 276,000 employees deliver audit, tax, and advisory services in 138 countries and territories.

**Whose data does the firm handle?**
Much of it is client data, and the clients are often in highly regulated industries.

**Why did KPMG choose to work with Anthropic?**
Lohr said the firm had followed Anthropic very closely from its founding onward. Anthropic's mission was intriguing from a partnership perspective, he explained, because the two organizations hold many values in common.

**Which value did he emphasize?**
Trust, which he called foundational. Clients expect it from KPMG's audit, tax, and advisory business, and Lohr said it is also what underpins confidence in the capital markets.

**How has KPMG's AI strategy changed?**
By Lohr's account, ten years before the interview the firm concentrated on predictive analytics, machine learning, and very bespoke applications of large language models for clients. The last three years were about bringing general intelligence to clients and to KPMG's workforce. The strategy at the time of the interview was to embed the firm's industry and domain knowledge, such as tax and legal, into AI platforms and products.

**What is Digital Gateway Powered by Claude?**
Digital Gateway is the platform on which KPMG's tax business runs, and KPMG considers it market-leading. Once Claude was integrated into the platform, the firm introduced Digital Gateway Powered by Claude. Lohr said it brings frontier AI directly into how KPMG works and delivers for clients "with greater intelligence, speed, and scale."